# Decision guide: what an MCP server's `source` tells you in the TypeScript Agent SDK

From Agent SDK v0.3.274, two types report where a Model Context Protocol (MCP) server's definition came from. `McpServerProvenance` accompanies an `mcp__*` tool, and `McpServerStatus` describes a server's state. Their `source` fields use the same values.

| `source` | What it means |
| :- | :- |
| `sdk` | An in-process server that your application registered |
| `plugin` | A server that a plugin provides, named `plugin:<plugin-name>:<server-name>` |
| `project` | A configuration scope, reported by a `.mcp.json` server |
| `dynamic` | A configuration scope, reported by servers passed in the `mcpServers` option, other than in-process SDK servers |
| `user`, `local`, `managed`, `enterprise`, `claudeai`, `agent` | The other configuration scopes |

**You want to know whether a server is your own in-process one.** Test for `sdk`. Registering such a server is possible only for the SDK host application, so no configured server can report that value, under any name.

**You passed a server through `mcpServers` and expected `sdk`.** Unless it is an in-process SDK server, it reports `dynamic`, even though your code supplied the definition.

**You are reading `McpServerStatus` to decide how far to trust a server.** Rely on `source` rather than `name`.

**You see a value that isn't in the table.** The set is open. Treat the server as a configured one, the same way you treat any server whose `source` isn't `sdk`.

**You want to know whether the Desktop app or the VS Code extension claims the server.** Check the separate `built_in` field of `McpServerProvenance` on hook inputs. It is `true` when one of them started the session and identifies the server as its own. This field requires Agent SDK v0.3.337 or later.